## Comparison: Four Create-and-List Pairs in the Claude API's Organization Endpoints

Federation issuers, federation rules, invites and service accounts share a shape in the Claude API. Each has a collection path under `/v1/organizations`, where `POST` creates an item and `GET` lists the items.

| Resource | Create | List |
|---|---|---|
| Federation issuers | `POST /v1/organizations/federation_issuers` | `GET /v1/organizations/federation_issuers` |
| Federation rules | `POST /v1/organizations/federation_rules` | `GET /v1/organizations/federation_rules` |
| Invites | `POST /v1/organizations/invites` | `GET /v1/organizations/invites` |
| Service accounts | `POST /v1/organizations/service_accounts` | `GET /v1/organizations/service_accounts` |

The operation names follow the table. They are Create Federation Issuer and List Federation Issuers, Create Federation Rule and List Federation Rules, Create Invite and List Invites, and Create Service Account and List Service Accounts. Multi-word path segments use underscores, as in `federation_rules` and `service_accounts`.

Create Invite is the call that invites a user to join the organization by email, while List Invites returns the organization's invites.

For the issuer, rule and service account pairs, Anthropic's API reference states one shared credential requirement. Both the create call and the list call need an OAuth access token with the `org:admin` scope, and an Admin API key is not accepted in its place. Listing is not exempt, so `GET /v1/organizations/service_accounts` needs the same token as the matching `POST`. That token has two possible origins: a workload identity federation rule, or the following command.

```
ant auth login --scope org:admin
```

The reference points readers of those three pairs to the guide "Manage WIF with the Admin API", in which WIF abbreviates workload identity federation.